Users of a support assistant complain to its product manager that they stare at a blank screen before the first word appears, even for questions that need no code run at all. The delay comes from starting a container for every session, including sessions where the agent only needs to think.

Claude Managed Agents removes that wait by running the harness that calls Claude separately from the sandbox where code executes. Claude begins reasoning immediately while the environment spins up in parallel, and sessions that never run a tool skip the container entirely. The user sees the first token without waiting on container startup.

In Anthropic's testing, this cut time-to-first-token by roughly 60% in the median case (p50) and by over 90% in the slowest cases (p95).